**My Python bash tool handler tokenizes commands with `shlex.split`, checks the first token against an allowlist and rejects tokens that are shell operators. So I can skip sandboxing, can't I?**

You can't. For the Claude API's bash tool, where your application runs the commands Claude requests, that check is a tripwire for obvious mistakes, and it isn't an enforcement boundary. It does reject chaining with `&&`, pipes and redirection when the operator is written as a separate word. An operator attached to a neighboring word slips past:

```text
cat data.txt|grep x
```

The tokenizer keeps `data.txt|grep` as a single token, so no token equals `|` and the pipe goes undetected. Isolation is the real control: put the entire bash session inside a container or a virtual machine.